A validation error stops a weather station's monitoring agent at its first screenshot. The dashboard spans an ultra-wide display, and the developer had expected the API to shrink oversized captures.

The `computer_toolset_20260801` toolset of Claude's computer use tool doesn't downscale. It rejects any screenshot or zoom image that exceeds the model's image limits. Every model that supports the toolset accepts up to 2,576 pixels on the long edge and 4,784 visual tokens in total, counted as `⌈width / 28⌉ × ⌈height / 28⌉`, or approximately 3.75 megapixels.

The application must resize each image before returning it in the `tool_result`, and that includes enlarged regions returned for `zoom`. It must also remember the scale factor. Claude's coordinates refer to the full-display screenshots it received, so they have to be scaled back to the real screen before each click.